**Craft and alignment in product management: Jess Yan's account**

In the claude.com article "Product development in the agentic era," Jess Yan, the product manager for Claude Managed Agents, describes how she uses her own product to unblock herself and free up time for the craft of her job. Claude Managed Agents is a suite of composable APIs for building and deploying cloud-hosted agents at scale. It was in beta when she wrote.

Yan divides product management into two kinds of work, craft and alignment. By alignment she means meetings with cross-functional stakeholders and teammates, status reports, and ticket backlogs with her engineering team. For most of her career, she says, alignment occupied her week, and shipping impactful products "often felt more transactional than generative." With Claude she can pressure test ideas, automate workflows and get unstuck, and she reports finally spending real time with users and her team on craft, which she calls the part of the job that always mattered most.

Her workflow now splits across Anthropic's products according to how well she understands a problem. Open-ended research and discovery, the murky early stage where she wants an ongoing conversation, happen in Claude and Claude Cowork. When she has greater clarity on the job to be done, she moves to Claude Code, where she writes and ships a custom agent for that job on top of Managed Agents. She says these new workflows changed her day-to-day work, but that the most meaningful shifts came when her team started developing Managed Agents.